**Four Social Platforms Compared in the `content-creation` Skill**

Anthropic's marketing plugin includes a `content-creation` skill that gives all social media posts a shared skeleton and then adjusts tone and format by platform.

The skeleton has four parts. A hook in the first line grabs attention with a question, a bold statement or a number. The body holds 2-4 concise points or a short narrative. A call to action (CTA) tells the reader what to do next, such as comment, click, share or tag. The post carries 3-5 relevant hashtags, and the skill marks this part as platform-dependent.

| Platform | Style | Format advice | Length guidance |
|---|---|---|---|
| LinkedIn | Professional but human | Paragraph breaks for readability | 1,300 characters is called the sweet spot before "see more" |
| Twitter/X | Concise and punchy | Strong opening words | Threads for longer narratives |
| Instagram | Visual-first captions with storytelling hooks | Line breaks, with hashtags in the first comment or at the end | No figure given |
| Facebook | Conversational | Questions | Under 80 characters for link posts |

Several entries come with the skill's own claims about what works. It says personal stories and lessons perform well on LinkedIn. For Facebook, it holds that questions drive comments and that shorter posts, under 80 characters, get more engagement for links. On Twitter/X the advice extends past publication, since the skill recommends engaging with replies.

Length advice differs most between LinkedIn and Facebook, with 1,300 characters on one and under 80 for links on the other. Instagram is the only platform of the four for which the skill says where hashtags belong.